**Answering "What will I be billed for?"**

Customers about to approve your app should already have this answer in front of them: they pay for the Claude usage that they and their users cause in your product, and for nothing else. Usage with any other cause doesn't belong on their Claude organization's bill. This rule governs Linked billing, the Claude Platform OAuth beta feature for billing Claude API requests to a customer, and your product should communicate it before linking.